**Reference Sheet: AIS, Arbitrage and Cargo Tools in the Kpler MCP Connector**

The Kpler plugin in the Claude marketplace is an MCP (Model Context Protocol) connector. Through it, Claude gets read-only access to Kpler's maritime and commodities intelligence. Each tool on its listing begins with the prefix `kpler_get_`, and none of them writes anything: all operations are read-only, and Kpler's data cannot be modified through the connector. This sheet covers three of its tool groups, fourteen tools in all.

**AIS vessel tracking (two tools).** AIS stands for Automatic Identification System. The connector's tools for this kind of vessel tracking are:

- `kpler_get_ais_historical`
- `kpler_get_ais_latest`

**Arbitrage (six tools).** All six share the stem `kpler_get_arbitrage_`, and two of them carry "timeseries" in their names:

- `kpler_get_arbitrage_benchmarks`
- `kpler_get_arbitrage_combinations`
- `kpler_get_arbitrage_products`
- `kpler_get_arbitrage_regions`
- `kpler_get_arbitrage_timeseries`
- `kpler_get_arbitrage_timeseries_rolling`

**Cargo and trade.** This group has no common stem beyond the shared prefix. It includes the following six tools:

- `kpler_get_cargo_fleet_metrics`
- `kpler_get_fleet_metrics_vessels`
- `kpler_get_flows`
- `kpler_get_lng_diversions`
- `kpler_get_port_calls_v1`
- `kpler_get_trades`

Two names in the cargo and trade group are easy to misremember. The port calls tool ends in a version suffix, `_v1`. The two fleet metrics tools are also built differently from each other: one places "cargo" before "fleet_metrics", while the other places "vessels" after it.